**An agent that wakes up when an incident opens**

Priya runs the on-call rotation for a logistics company. Her AI agent summarizes PagerDuty incidents well, but only after someone opens a chat and asks, which at 3 a.m. means nobody does.

The fitting mechanism is Events, an extension to the Model Context Protocol (MCP) defined in SEP-3415, an Extensions Track proposal created 2026-10-05 that has Final status. Events lets an MCP client subscribe to things that happen in an upstream system, such as a PagerDuty incident, a Slack message or a GitHub push. The agent then reacts when the thing occurs, without the user being present.

Priya needs an MCP server that offers an incident event type and a client that subscribes to it. The extension is defined for protocol revision `2026-07-28` and later.